"How long until we touch this again?" a product manager at a camping-gear rental startup asks after the team generated its own signing authority so that claude.ai could reach the reservations server. The engineer guesses five years and is nearly right.

For a Claude Enterprise MCP tunnel using the "Your own CA" option, the certificate authority (CA) that you create lasts 5 years. The OpenSSL command that creates it sets this lifetime with `-days 1825`.

The working deadline is earlier than the expiry date, though. You replace your own CA more than 90 days before it expires. The engineer takes the creation date, adds 1825 days, counts back 90 days, and schedules the replacement to be finished ahead of that point. A ticket dated for the final month or two of the CA's life would be too late.